# Specification: a stop handler for resumable turns that use tools

This specification defines how a hand-written client reacts to each response when a Claude API request enables Resumable Messages (beta, header `resumption-2026-10-08`). A turn is Claude's whole reply, possibly spread over several responses. Client tools run in the application, and server tools run on the API.

**State A: paused, with client tool calls present.** The handler MUST send complete `tool_use` blocks back with the turn's other complete blocks and MUST NOT add a `tool_result`. A pause may interrupt a call midway. The handler MUST NOT parse or execute that unfinished call.

**State B: `pause_turn`.** This stop comes from server tools. The response holds `stop_details.resumption`, and none of its blocks is incomplete. The handler resumes with the token, and the API then runs whichever server tool calls still lack a result, except skipped calls.

**State C: `stop_reason` is `tool_use`.** The handler runs the client calls from every response of the turn, apart from skipped calls. It then sends a new `user` message containing one `tool_result` per call it ran, keeps `resumption` enabled, and omits the token.

**State D: early stop without a token.** The handler follows the Resumable Messages guidance for a response that has no token. This state MUST be implemented for message threads, where a response might not be given a token, and it can also follow a `pause_turn`.

**Invariant for all resuming requests.** Once any response of the turn has returned a `container` object, each resuming request includes the most recent container ID.